**Learning to generate Excel, PowerPoint and PDF files with Claude**

A developer who wants an application to have Claude produce Excel, PowerPoint or PDF documents can study worked examples in Jupyter notebooks that Anthropic publishes on GitHub. These notebooks show document generation through Skills, which are packages of instructions, code and resources that Claude discovers and loads dynamically. Their stated audience is developers learning Skills integration. The collection is called the Skills cookbook, and it is found under `skills/` in the anthropics/claude-cookbooks repository.